Paid campaigns for a furniture retailer are Andrés's responsibility, and they run on both Google's and Meta's advertising platforms. Each Monday he reviews how they performed, and he would prefer to ask questions in plain language instead of switching between reporting screens.

Abency's plugin in the Claude marketplace lets users analyze Google Ads and Meta Ads from Claude. It connects Claude to a marketing agency, and Abency says a single connection covers all brands with no dashboard to open. Seven tools in its list carry the `ads_` prefix:

```
ads_ad_groups
ads_ads
ads_campaigns
ads_compare
ads_overview
ads_search_terms
ads_timeseries
```

The names refer to ad groups, ads, campaigns, comparison, an overview, search terms and time series. The verb that Abency uses for advertising is "analiza" (analyze), which fits Andrés's weekly review of both platforms.